Two teammates at a logistics startup share a complaint. Lena writes TypeScript and Omar writes Python, and both get JSON back from their agents that their code treats as an untyped blob. A misspelled field name goes unnoticed until the program runs.

Both use structured outputs in the Claude Agent SDK, the feature that makes an agent return validated JSON matching a schema. For full type safety, they can define that schema with a schema library for their language. Lena uses Zod in TypeScript, and Omar uses Pydantic in Python. The libraries generate the JSON Schema, and each developer gets strongly typed objects back, with autocomplete and type checking.

Lena has one extra step. The Claude Agent SDK validates schemas with JSON Schema draft-07 and rejects schemas that declare a newer version, while Zod targets draft 2020-12 by default. She passes `target: "draft-7"` to `z.toJSONSchema` when converting.